A game studio's build engineer, Tomás, is tired of rerunning a long release from the very start whenever the last stage breaks. He would like his Claude Code slash command to remember how far it got.

"Checkpoint Recovery", a pattern in advanced-workflows.md from the plugin-dev plugin's command-development skill (anthropics/claude-plugins-official), splits a multi-stage command into checkpoints. Its example has three, for validation, build and deploy, and appends a line to a log after each step. The !` syntax runs bash:

```markdown
## Checkpoint 1: Validation
!`validate.sh`
echo "checkpoint:validation" >> .claude/deployment-checkpoints.log

## Checkpoint 2: Build
!`build.sh`
echo "checkpoint:build" >> .claude/deployment-checkpoints.log

## Checkpoint 3: Deploy
!`deploy.sh`
echo "checkpoint:deploy" >> .claude/deployment-checkpoints.log

If any step fails, resume with:
/deployment-resume [last-successful-checkpoint]
```

The log records each checkpoint reached. When the deploy stage fails, Tomás runs `/deployment-resume` with the last successful checkpoint as its argument, so the work continues from there instead of from the beginning.